"Remove contact" is the control in the Internal help contact section that clears a Claude Team or Enterprise organization's help contact, the in-house person or team members ask about access, seats, and managed features. A Primary Owner or Owner clicks it, and members then see the Primary Owner's name and email in Settings > Account again.